For the eval report to open a readable transcript when a case is clicked, the runner must save the Claude app's conversation in a fixed shape. Under `/claude-api build-eval`, that shape is a JSON list in which every turn has `role` and `content`, and may add `thinking`, `name` or `attachments`. A turn's role must be `user`, `assistant`, `system`, `tool_call` or `tool_result`. One such list is written per case id and repetition number, at the path `traces/<id>_rep<k>.json`.